**Q: If I give the Common Room compose-outreach skill just a company name and no person, what does it pull, and who does it write to?**

A: In its first step, the skill has Claude retrieve four kinds of data on the target from Common Room: recent product activity and engagement, community activity, third-party intent signals (job postings, news, funding), and relationship history (prior contact, meetings, email opens). When you name a person, Claude researches that contact. With only a company, Claude picks the best contact by title, engagement and role. One group never comes up: contacts who have opted out are left out, so they can't be researched, drafted for or enrolled through this skill.